`usage` appears at two points in a streamed Claude Messages API response. In `message_start` it holds initial counts such as `{"input_tokens": 25, "output_tokens": 1}`, while `stop_reason` is null and `content` is empty. In the later `message_delta` it sits next to the stop reason:

```sse
event: message_delta
data: {"type": "message_delta", "delta": {"stop_reason": "end_turn", "stop_sequence":null}, "usage": {"output_tokens": 15}}
```

The token counts in the `usage` field of `message_delta` are cumulative.